New documents land in a shared folder every week, and each one gets the same checklist. Asking again every Monday is unnecessary, because Claude Tag can run the review as a recurring job from a single Slack request. One detail needs care: write the timezone next to the time, since UTC is what schedules run in.

```text
@Claude every Monday at 9am Pacific, check the shared folder for documents added in the past week, review each against the review checklist, and post the findings here.
```